Company data that is sparse and messy has to be turned into a comparable view, and Anthropic identifies that task as the process distinctive to venture and growth investors. Its suggested first uses of Claude for these investors are roll-ups of portfolio key performance indicators (KPIs), diligence on founders and markets, and sourcing. Anthropic lays this out in the guide "The AI Investment Firm."